# Decision guide: will Claude project tags capture this spend?

Project tags attach an organization's own codes (WBS, charge, or client-matter numbers) to Claude projects so that most project spend can be viewed by code in organization settings or through the API. Three questions determine whether a given piece of work is covered.

**1. Is the organization eligible?** The feature is a beta for Claude Enterprise plans and needs no activation. It is unavailable with a HIPAA configuration, customer-managed encryption keys (CMEK), zero data retention (ZDR, including ZDR for Claude Code), minimal data retention, or data stored outside the US, and it is unavailable when Claude Desktop is routed through the organization's own model provider.

**2. Does the work happen in a project?** If not, it gets no tag.

**3. Which product is being used?** These are reported by project:

- Chat in a project.
- The unified chat and Cowork experience in a project.
- Cowork tasks on the user's computer, on Claude Desktop 3.6556.1 or later, with one project picked for the task.
- The new version of projects (beta), with limits.
- Claude Code in the terminal or on desktop, once its project has been set, on Claude Code 2.1.305 or later or Claude Desktop 3.6556.1 or later.

These fall outside project tags:

- Claude Code on the web, unless the project is on the new version.
- Claude Code through Amazon Bedrock, Google Cloud Vertex AI, a gateway, or an API key.
- The Claude API and the Claude Console.
- Claude for Office, Claude in Chrome, and Claude Design.
- Claude in Slack and Microsoft Teams.
- Artifacts and voice mode.